Transcripts that remain until you remove them come with sessions that are stateful resources. A feature built this way is marked as not eligible for zero data retention (ZDR), apart from self-hosted Managed Agents under Legacy ZDR. The feature is Claude Managed Agents, which is in beta and uses the beta header `managed-agents-2026-04-01`.